A gardening journal app lets Claude keep running notes on each user's plots: what was sown, where, and when. Its developer budgeted a week for building a separate caching path for that note-keeping ability, on the assumption that anything persistent would clash with cached prompts.

That week can go elsewhere. On the Claude API, this ability is the memory tool, and it is a standard client tool with no special caching interaction. Prompt caching, which lets later requests read an unchanged prompt prefix from cache instead of reprocessing it, handles the memory tool like any other client tool.

The general rules are enough. Put `cache_control: {"type": "ephemeral"}` on the last entry of the `tools` array, which caches every tool definition from the first through that marker. Keep the definitions stable between requests, since modifying any of them invalidates the tools, system and messages caches together.